A security consultant running a multi-stage analysis of a client's database server sees the review of option combinations finish and asks whether another step follows, and where the output went.

Nothing follows. The Configuration Interaction Audit is stage 3 and the last stage of the attack-surface-analysis pipeline in the Claude Security plugin for Claude Code. Claude writes the stage's `findings/` directory and `inventory.md` file in the layout that the skill's `SKILL.md` gives, on local disk only. It then gives the report as its final message. That report stands alone, so the consultant can read it without the other files. Because no stage comes after it, the audit writes no handoff, and its report closes the pipeline.